A Claude Console organization is what lets a company use Anthropic's Admin API. When the company has one, it can use the Admin API with that organization, and this includes the Claude Code Analytics API endpoint `/v1/organizations/usage_report/claude_code`, which returns daily aggregated Claude Code metrics. The Admin API isn't available to organizations on the claude.ai Team plan, and an individual Console account has to set up an organization before it can create an Admin API key.